**Reference: what Claude is connected to at Juno**

Juno is an AI health assistant for people with chronic illness. Claude appears in two places at the company: in the agents that users talk to, and in the tools that the two founders build with. This reference lists what Claude works from in each place, as described in the Claude customer case study on Juno.

**In the product**

- **Uploaded health data.** Users add medical history, records, diagnoses and medications directly. The agents work only from what each person chooses to share.
- **Devices and wearables.** The app pulls in their data where available.
- **Gmail.** A connection described as newly available lets users import test results and referral letters buried in their inboxes.
- **Electronic records.** Direct integrations with health systems' records were in development, not yet available, at the time of the case study.
- **Tools.** The voice and text agents share roughly 50 of them, for tasks like medication tracking and calendar management. With these, Juno can update a medication log, report what a user has missed, or rebuild a low-energy day around the most important tasks and move the rest later in the week.

**In development**

- **`design.md`.** This spec, written when the front end started in Claude Design, sets out fonts, structure and colors for Claude to follow on new screens. Claude drafts ten layouts, and the founders choose one to refine by hand.
- **Mobile simulators.** They run in the cloud around the clock and are linked to Claude Code through the Model Context Protocol (MCP). Claude Code reproduces a bug across devices and applies a fix. CI/CD checks with a Claude Code review follow, and the fix is confirmed before it ships.